**Q: I spotted a deprecation notice in the MCP draft spec, and the proposal behind it is already Final. So the feature is officially deprecated now, right?**

Not necessarily. Under SEP-2596 (Final, created 2026-04-17), a deprecation SEP reaching Final only schedules the deprecation. At that stage the changes land in the draft Model Context Protocol specification, under `schema/draft/` and `docs/specification/draft/`, which is why a notice can show up there first.

The feature actually enters the Deprecated state when the revision carrying those changes is released as Current. That same release starts the minimum deprecation window, the period the feature must remain Deprecated before it is eligible for removal. Check whether the revision named in the notice has been released as Current.